**Do I have to annotate every field for the Claude Java SDK to pick it up in a structured outputs schema?**

No. Access modifiers decide the default. When the SDK derives a JSON schema from your class, it includes the properties represented by `public` fields or `public` getter methods, and it skips fields and getters that aren't `public`. Jackson annotations are for the exceptions: `@JsonIgnore` takes a `public` member out, and `@JsonProperty` brings a non-`public` member in.

```java
static class Album {
    public String title;       // included by default

    @JsonIgnore
    public String genre;       // public, but excluded

    @JsonProperty
    private int trackCount;    // non-public, but included

    private String cacheKey;   // excluded by default
}
```

At least one property has to remain in each class, otherwise the SDK reports a validation error.